A finance controller at an engineering firm whose staff use Claude Enterprise keeps a spreadsheet with one line per employee: the most that person may spend on Claude and how much they have used so far. She wants a script to fill it in. The Claude API has a beta organization endpoint for this, List Effective Spend Limits, which reports every member's effective spend limit together with their spend so far in the current period:

```bash
curl https://api.anthropic.com/v1/organizations/spend_limits/effective \
    -H 'anthropic-version: 2026-10-21' \
    -H "Authorization: Bearer $ANTHROPIC_API_KEY"
```

The endpoint works only for Claude Enterprise organizations; a Claude Console organization cannot use it. One error it can return is HTTP 400 with `error.details.error_code` set to `organization_type_not_supported`.